To get one MP4 from raw video and raw audio captured with the Zoom Meeting SDK on Linux, each input is preceded by its format flags, and the command ends with `-c:v libx264 -c:a aac -shortest output.mp4`. The partner-built Zoom plugin's Linux reference does this with `ffmpeg`:

```bash
ffmpeg -video_size 640x360 -pixel_format yuv420p -f rawvideo -i video.yuv \
       -f s16le -ar 32000 -ac 1 -i audio.pcm \
       -c:v libx264 -c:a aac -shortest output.mp4
```

Separate conversions yield a WAV from PCM and an MP4 from YUV:

```bash
ffmpeg -f s16le -ar 32000 -ac 1 -i audio.pcm output.wav
ffmpeg -video_size 640x360 -pixel_format yuv420p -f rawvideo -i video.yuv -c:v libx264 output.mp4
```